While drawing an architecture sketch for a class project, a computer science student named Lena gets stuck on one box. Her Mac app will use Claude through Apple's model tools, and she needs to know whether Claude runs on the laptop itself or somewhere else.

Claude belongs on the server side of her drawing. The beta Swift package that Anthropic announced on June 9, 2026 adds Claude to Apple's Foundation Models framework as a server-side `LanguageModel`. Apple's own model is the on-device one, and Claude is the one that the app reaches on a server.

Lena can therefore draw two boxes: Apple's on-device model on the Mac, and Claude on the server. Her app reaches both through the same `LanguageModelSession` API, the interface that the framework uses for calling a model.